Six part-time agents answer chat for a laundry pickup service. Most of their day goes to the same questions about pickup windows and bag sizes, so damaged-garment complaints sit untouched. Their replies also differ widely: one writes formally, another in slang. A shared file of copy-paste snippets has fixed neither problem.

Both symptoms appear among Anthropic's indicators for using an LLM (large language model) such as Claude to automate portions of customer support. With a high volume of repetitive queries, Claude excels at handling many similar questions efficiently, which frees human agents for more complex issues. For a consistent brand voice, Claude can be instructed to represent the brand's tone and values consistently, whereas human agents might vary in communication style.

The developer can build a chatbot on the Claude API for the routine questions, instruct Claude on the service's tone and values, and leave garment complaints to the agents.